**Retrieving context from the knowledge graph and the code graph**

Relevant context for a Claude Code session may sit in Cognee's permanent knowledge graph or in the code graph of an indexed repository. One component of the Cognee Memory plugin searches both, and it can apply a filter for the user, project or agent data category. The name of that component is `cognee-recall`.